Ten to fifteen thousand words, 30-50 pages and 60-80% page density are the size targets for an equity research initiation report built with Anthropic's initiating-coverage skill. The 10,000-15,000 word range and the page range are both labeled as minimums, and no section of the report may be left short of its full text. Claude receives these instructions in the closing checklist of the Task 5 (Report Assembly) workflow, a reference file of that skill in the equity-research plugin of the anthropics/financial-services GitHub repository.